A mobile developer building a music-lesson app has Zoom's files sitting directly in his project rather than pulled in through npm, and he needs to swap them for a newer release.

The SDK Upgrade Guide in the partner-built Zoom plugin, found in Anthropic's knowledge-work-plugins repository on GitHub, treats native SDKs separately from the npm-based Web SDK and gives four steps. He downloads the new SDK from the Zoom Marketplace at https://marketplace.zoom.us/, which requires signing in. He replaces the SDK files in his project with the new ones. He updates linker or framework settings if needed. Finally, he rebuilds the project.

The linker and framework step is conditional in the guide, so it applies only when the new SDK calls for it. As with every Zoom SDK upgrade, the guide says to check https://developers.zoom.us/changelog/ first.